A biotech startup's CTO has one AI assistant and wants clear signals for when to move to several cooperating ones.

Anthropic's guide "Building Effective AI Agents" recommends multi-agent architectures in three cases. The first is open-ended problems whose steps are hard to predict and that need room to pivot or explore tangential connections. The second is a need for specialized expertise that would overwhelm a generalist agent; the guide cites research showing single agents fall off sharply with two or more distractor domains. The third is broad queries pursuing multiple independent directions simultaneously, where parallel processing gives substantial performance gains.

The guide calls these systems particularly effective for complex research, comprehensive analysis spanning multiple disciplines, and sustained autonomous operation across diverse knowledge domains.